**Most of our equipment has no sensors at all. Is Claude for Manufacturing's breakdown-diagnosis skill basically crippled for us?**

No. The skill's reference says that having no sensor data is very common, since most assets in most plants are not instrumented. In that situation the breakdown-diagnosis skill carries on with its other four kinds of evidence: technicians' free-text close-out notes, maintenance history, photos, and the manufacturer's manual. Claude is told to say plainly that sensor evidence was unavailable. The reference is direct about how to regard such a case: "This is not a degraded run; it is the normal one."